**Finishing in-app Google sign-in when Google shows a checkbox**

After a user clicks **Sign in with Google Cloud** in Claude Desktop 19.28495.1 or later to reach Claude Models on Google Cloud (Anthropic managed), Google may present a checkbox in the browser. Leaving it unselected means the sign-in can't be completed, which is why administrators should mention it to users. The box to select reads **See, create, edit, and delete your Anthropic-managed Claude Platform resources**.